# Design note: columns for a Cowork usage table

This note describes a table loaded from `cowork_metrics` in the List User Activity response (`GET /v1/organizations/analytics/users`). The endpoint serves Claude Enterprise organizations and requires the `read:analytics` scope on the API key.

**Plain totals.** `message_count` (messages sent in Cowork sessions) and `skills_used_count` (total skill invocations) are typed as numbers and map to non-null columns.

**Distinct counts.** `distinct_session_count` and `distinct_skills_used_count` get nullable columns, because aggregated rows return null where a distinct count cannot be computed. The table also records whether the request used date-range mode (a span of days instead of one `date`), since both values are then approximate with a typical error under 2%.

**Per-tool edit columns.** Four fields count successful tool calls in Cowork sessions: `edit_tool_count` for Edit, `multi_edit_tool_count` for MultiEdit, `notebook_edit_tool_count` for NotebookEdit and `write_tool_count` for Write. Each is null while the file-edit metrics are not enabled for the organization, so the loader stores null unchanged.

**Plugin columns.** `plugins_used_count` totals plugin invocations and `distinct_plugins_used_count` says how many different plugins were involved. Both are null while Cowork plugin-use metrics are not enabled for the organization. The distinct one also follows the range and rollup rules above.

**A companion column for unified chat.** Chat and Cowork unified means Cowork's features inside claude.ai chat, and activity under it is reported in `chat_cowork_unified_metrics`. The table keeps `chat.distinct_conversation_count` from that object, the distinct chat conversations a member participated in while the feature was on, next to `sessions.message_count`. The pairing matters because a chat can drop out of the conversation count on a day when all its messages count in `sessions.message_count`. This column is likewise approximate over a range and null on aggregated rows where it cannot be computed.